`client.files` in the Anthropic TypeScript SDK manages files stored with the Claude Files API through four methods. `list()` enumerates the files, `retrieveMetadata(fileId)` reads the metadata of one file, `delete(fileId)` removes a file, and `download(fileId)` fetches its content. All four work without a beta header on SDK 0.119.0 or later. The Files API is not available on Amazon Bedrock or Google Vertex AI.

```typescript
client.files.list();
client.files.retrieveMetadata(fileId);
client.files.delete(fileId);
client.files.download(fileId);
```